**Five mistaken beliefs about WIF in GitHub Actions**

With Workload Identity Federation (WIF), a GitHub Actions run exchanges a GitHub-issued identity token for a short-lived Anthropic access token, provided the token's claims satisfy a federation rule. These beliefs about the arrangement are wrong.

*"A prefix with our organization's name keeps outsiders out."* Used alone, `subject_prefix: "repo:your-org/*"` matches all of the organization's repositories. Lacking a `ref` constraint, it also matches `pull_request` runs that come from forks, so anybody who can open a pull request against one of those repositories could get a federated Anthropic token.

*"Naming the production environment is the whole job."* For a deploy job, `subject_prefix: "repo:your-org/your-repo:environment:production"` is the prefix to match. The second half happens in GitHub, where that environment should have required reviewers.

*"GitHub's token is good until the job ends."* It lasts roughly 5 minutes from issuance. What survives for the full job is the endpoint in `ACTIONS_ID_TOKEN_REQUEST_URL`. A job that runs past the Anthropic token's lifetime should repeat its token-fetch step periodically, or loop it in the background, so the file named by `ANTHROPIC_IDENTITY_TOKEN_FILE` stays current.

*"Every SDK can skip the token file."* The alternative to the file path is a token provider that calls `ACTIONS_ID_TOKEN_REQUEST_URL` directly. The Anthropic SDK accepts one except in Java.

*"The error message will say what is misconfigured."* A denied exchange produces a `401` `authentication_error` reading `Authentication failed`, and the text is identical whichever check rejected the token. A successful exchange is easier to recognize: the `access_token` starts with `sk-ant-oat01-`, and `expires_in` gives a number of seconds.